**Q: I'd like to have my answers ready before I open my first matter in the Commercial Counsel plugin. What will it ask me?**

Running `/commercial-legal:matter-workspace new <slug>` in the commercial-legal plugin from Anthropic's claude-for-legal repository starts an intake interview with seven items:

1. Client: the party you represent, or the internal business unit if you are in-house.
2. Counterparty: the other side, which may be multiple parties.
3. Matter type.
4. Confidentiality level.
5. Key facts, in 2–5 sentences.
6. Matter-specific overrides to the practice playbook.
7. Related matters, given as their slugs (the short names that identify matters).

One example that the `matter-workspace` skill gives for an override is "client requires 24-month LoL cap not 12".